Vibe and natural conversational abilities decided the outcome when Hume AI compared multiple AI models for its voice work, according to Anthropic's case study. Hume's founder, Alan Cowen, called the selected model "very eloquent" and said it "has a really good personality that people enjoy talking to." The model he was describing was Anthropic's Claude, with no version specified for that evaluation.